Nothing was saved to disk until the owner's answers arrived in the sample run of the Claude Cookbook vulnerability detection agent (April 22, 2026; Python Claude Agent SDK, `claude-opus-4-7`). One `ClaudeSDKClient` session ran two turns. The first read `canary.c` and produced a printed draft; the second called the built-in Write tool. Here `collect` is a notebook helper that drains each response, and `tm_options` is the session's `ClaudeAgentOptions`:

```python
async with ClaudeSDKClient(options=tm_options) as tm_agent:
    await tm_agent.query(BOOTSTRAP_PROMPT)
    draft_tm = await collect(tm_agent.receive_response())
    await tm_agent.query(INTERVIEW_PROMPT)
    await collect(tm_agent.receive_response())
```

That second, interview turn left `THREAT_MODEL.md` in the target directory.